**Too many ways to pay, no date to pay by**

Luis repairs commercial refrigerators. His last reminder to a restaurant that often pays late listed three payment options, asked for a phone call and said "soon" instead of naming a day. Nothing arrived.

The invoice-chase skill in Anthropic's Small Business plugin has a firm reminder example for repeat late payers, and it credits two choices that Luis's email lacked. One is a single clear deadline in the body of the message. The other is a single call to action, meaning one thing the customer is asked to do, which here is one payment link. The sample, written for a made-up customer, puts both in one short paragraph:

> Please remit payment by May 2. You can pay online here: [Pay Invoice #1038 — USD 450]

Luis's rewrite would name one date and offer one link.